`client.messages.create` in the Anthropic Python SDK turns off thinking on Claude Haiku 5.5 when it receives `thinking={"type": "disabled"}`. The model then answers the Messages API request without reasoning first, at `high` effort or lower. The loop below goes through `response.content` and prints each block whose `type` is `"text"`.

```python
client = anthropic.Anthropic()

prompt = (
    "Classify this support ticket as billing, bug, or feature "
    "request. Reply with the label only: I was charged twice "
    "for my March invoice."
)

response = client.messages.create(
    model="claude-haiku-5-5",
    max_tokens=1024,
    thinking={"type": "disabled"},
    messages=[{"role": "user", "content": prompt}],
)

for block in response.content:
    if block.type == "text":
        print(block.text)
```